**Q: Where do custom color themes live in Claude Code, and must I restart to see edits?**

They live in `~/.claude/themes/`, and no restart is needed. Claude Code reads that directory at session start, hot-reloads it when files change, and lists the themes in `/theme`. Each `.json` file there defines a custom color theme as a built-in `base` preset plus an `overrides` map of color tokens. You can run `/theme` in a session to create one, or write the JSON yourself. When you select a custom theme, Claude Code stores `custom:<slug>` as your theme preference.